Yesterday's saved checkpoint and today's new one raise a question for anyone auditing Access Transparency events on Claude Platform: did the log merely gain entries, with nothing dropped or edited? A consistency proof answers it. A narrower question is whether one particular event occupies its position under a given checkpoint, and an inclusion proof answers that. These are the two proofs that the beta transparency log supports, where a checkpoint means Anthropic's signed commitment to the log's contents.